After denying one of his agent's built-in tool calls, Liam, a QA engineer, looks for the record of how that call ended. His test harness watches only `user.tool_result` events and finds nothing.

In Managed Agents sessions on Amazon Bedrock (beta), the record is an `agent.tool_result` event. This event is the result of a tool call that the service ran or ended itself. Examples are a memory tool call and a built-in tool call that was interrupted or denied. It has `content`, `is_error` and `tool_use_id`, which is the id of the matching `agent.tool_use` event.

```
GET /anthropic/v1/sessions/{session_id}/events?types[]=agent.tool_result
```

Liam should keep his existing check as well. A call that goes to the sandbox normally gets `user.tool_result` instead, so the harness has to handle both event types.